**Filing a ticket about a Claude API refusal that I think is wrong. What do they need from me, and should I try anything first?**

Try rewording the request first. Contacting support is the step for a request that is still declined after you've rephrased it.

If the reworded version is refused too, use the instructions at https://support.claude.com/en/articles/9015913-how-to-get-support and include the request ID of the declined call in your ticket.

One thing to check while you reword: if this is a multi-turn conversation, a declined turn left in the history keeps drawing refusals from the same model. Rephrase or remove that turn itself, since adding a new message after it leaves the cause in place.